**Tunnel OAuth configuration** is turned on while a Claude Enterprise Owner adds an MCP tunnel connector in claude.ai at **Organization settings > Connectors**. The Owner first removes any existing connector for the server, which makes each member connect again. Next comes a custom connector, of type **Web** if asked, whose URL is the MCP server's tunnel hostname plus its path. With **Advanced** open if present and OAuth as the **Sign-in method**, the setting is under **OAuth client**. Correcting an entered value later means removing the connector and adding it again.